A network-troubleshooting bot rebuilds its tool list for each request. When it sends back the output of a diagnostic function, it includes only the diagnostic tools and leaves out the one for consulting a second model. Some of these follow-ups are rejected with a 400.

The cause can be a pending advisor call. With the Claude API advisor tool (beta `advisor-tool-2026-03-01`), a call is pending after `pause_turn`, or when there is `tool_use` in the same turn. A request sent without the advisor tool during that time returns a 400. The fix is to keep the advisor in `tools` on every continuing request.

Dropping it once the call finishes has its own risk: removal is an edit to `tools` that invalidates earlier thinking blocks, which can return a 400 where the history-editing check is enforced. Remove the advisor only in new conversations.